"Android Common Issues" is the troubleshooting guide for Zoom Video SDK apps on Android inside the Zoom plugin, a partner-built Claude plugin in Anthropic's `anthropics/knowledge-work-plugins` GitHub repository. The file sits at `partner-built/zoom-plugin/skills/video-sdk/android/troubleshooting/common-issues.md`. It covers four problems, each under its own heading: "Token invalid / join fails", "Local video/audio not starting", "Remote tiles not updating" and "Build problems after SDK upgrade". Every heading is followed by two short checks.